Ben mistyped two settings while editing his company's Claude Code rules late on a Friday. One typo was `availableModel` at the top of the block, and the server refused to start. The other was a misspelled variable name under `env`, and the error never mentioned it.

Both results come from how the Claude apps gateway validates `gateway.yaml`. At boot it checks each managed policy's `code` or `cli` document, the block of Claude Code settings, against the CLI's settings schema. An unrecognized top-level key fails boot, and the error lists every offending key, so Ben can correct them all in one pass, here to `availableModels`.

Some parts of the schema are deliberately open and accept arbitrary values, because newer clients may recognize entries that the gateway's schema doesn't. These include `env`, `pluginConfigs`, and keys nested under `permissions`. Ben has to proofread those himself, since validation lets them through.